**An event in our Claude Tag history names no person, just `api_actor` and an `apikey_` value. What am I looking at?**

That change came through the Claude Tag API, the beta API for Claude Enterprise organizations. In an Activity Feed event from that API, the actor is an `api_actor`, and it is identified by the `apikey_` ID of the Enterprise Admin API key that was used.

To trace the change, compare that `apikey_` ID with the IDs of your organization's Enterprise Admin API keys. The event name usually can't tell you the origin, since API changes and claude.ai changes record the same events, apart from a few exceptions such as replacing a secret.